A developer at a furniture retailer is building a support assistant on the Claude API. Whenever she wants to see which agents or uploaded files exist, she opens an editor, writes a ten-line throwaway script, runs it once and deletes it.

The Anthropic CLI, whose command name is `ant`, removes that chore. It exposes every Claude API resource as a shell subcommand, so agents, environments, skills, vaults, files and sessions can all be reached from a terminal prompt. Calls such as `list`, `retrieve` and `archive` cover the questions her scripts were answering.

On Linux, WSL or macOS, she can install it with one line:

```sh
curl -fsSL https://platform.claude.com/install/ant.sh | sh
```

With `ANTHROPIC_API_KEY` set in her environment, `ant` has a credential, and it talks to the same API that her application reaches through the SDK.